**Keeping a person in the loop for purchases, messages and terms**

A click that buys something looks like any other click to the approval code in the Anthropic Python SDK's browser toolset (`browser_toolset_20260801`, on `client.beta.messages`), which knows only the tool name, its input and the tab's URL. So on a site where the model could make a purchase, send a message or accept terms, clicks, `type`, `key` and `form_input` should each go to a human. Running scripts with `javascript_exec` and uploading with `file_upload` deserve human review on all sites. The place to implement both rules is the `confirm` option, a callback asked before each call.